A customer's own codebase, its tickets and its software delivery knowledge are the three sources of grounding for the agents in one Claude Marketplace product that takes engineering work from ticket to production. Those agents run on Claude, according to the product's listing on claude.com. The product is the software factory platform called Cosmos by Harness.